**A search list for old query parameters**

Updating query strings written for Claude's legacy Usage and Cost API starts with finding the names that changed. Each one maps to a name in the Usage and Cost Analytics API (beta):

- `bucket_width` turns into `time_bucket_width`.
- `context_window[]` gains an "s" and is written `context_windows[]`.
- `account_ids[]` and `service_account_ids[]` merge into `actor_ids[]`, and the tagged IDs stay the same.
- `group_by[]=account_id` and `group_by[]=service_account_id` give way to `group_by[]=actor` or `actor_type`, with values read from `actor.user_id` or `actor.service_account_id`.